**Handing off a Claude Enterprise setup step, as seen in the Compliance API**

A step in the Claude Enterprise admin setup checklist can be handed to a teammate, whether that person is already an organization member or is an email address that has not yet joined. A new handoff takes the place of any previous one for the same step. In the feed at `GET /v1/compliance/activities`, the handoff has the type `admin_setup_checklist_step_delegated`, and calling it off has the type `admin_setup_checklist_step_delegation_cancelled`.